A researcher recording remote interviews over a weak connection finds that her meeting bot drops, comes back a few times, and then quits for good before the session ends.

The RTMS Bot guide in the partner-built Zoom plugin (Anthropic's knowledge-work-plugins repository) files this under "Frequent Reconnections" for Real-Time Media Streams bots. It suggests increasing `reconnect_max_attempts`, for example 5 instead of 3, and increasing `reconnect_base_delay_ms` if the network is slow.

Both settings feed the guide's reconnection handler. It gives up once the attempt count exceeds `reconnect_max_attempts`, and it computes an exponential backoff from the base delay:

```javascript
const delay = this.config.reconnect_base_delay_ms
              * Math.pow(2, this.reconnectionAttempt - 1);
```

More attempts let the bot keep trying longer, and a larger base delay lengthens every wait.